An operations manager keeps an inventory of every tool her team's Claude connectors expose, and the marketing group has just asked to add one for growth work. She needs the exact count and names. The Revnu connector, which lets Claude delegate go-to-market work to the Revnu AI growth agent, lists 24 tools. Seven of them concern the agent and the account:

- `ask_revnu`
- `agent_message_status`
- `agent_status`
- `agent_thread`
- `whoami`
- `customer_sync`
- `results_get`

The remaining 17 have names beginning with `lead`, `blocklist`, `review` or `workflow`. Her inventory entry can record the total of 24 and copy these seven identifiers as written, all in lowercase, with underscores in every name except `whoami`.